A property management company has ticket-routing agents that rely on stored credentials. It runs self-hosted Claude Managed Agents 0.14.0 and never configured a key for encrypting them. In a test upgrade to 0.20.0, the server won't start.

For upgrades from 0.14.0 or earlier, the server needs an encryption key to start. Supply it with `CMA_STORE__CREDENTIALS_ENCRYPTION_KEY`, which is one of the database settings.

Setting the key gets past the startup requirement, but this company has a second step. When a deployment had no encryption key, its stored credentials don't work until you run this command after the upgrade:

```bash
cma-server reseal
```

The company's plan therefore has two entries: set `CMA_STORE__CREDENTIALS_ENCRYPTION_KEY` before starting the new release, and run `cma-server reseal` after the upgrade so that the existing credentials work again.